**Three sorts of tool, one museum assistant**

A museum's collections assistant on Claude Managed Agents mixes built-in tools, tools from an MCP server for image archives, and a custom tool that queries the loan registry. Curators want to keep talking to it during slow jobs. The developer fears that only one kind of tool can run in the background, and he also wonders whether timeouts go away.

Async tools handle all three kinds. Calls to built-in, MCP and custom tools can each run while the agent continues. To enable the feature, create the session with `async_tools` set to `{"type": "enabled"}` and the beta header `managed-agents-2026-04-01`. It's in beta on select models.

Time limits remain. Each call keeps its time limit even though the agent isn't blocked on it. Calls that run as MCP Tasks are the exception.